Reading a test result for a Claude Enterprise MCP tunnel means answering two questions in order. Which log line belongs to the connector the member used, and how did the MCP server respond? Both answers are on the `request completed` lines that the `mcp-proxy` service logs. Comparing the connector's hostname with `request_host` settles the first question. The value in `status` on that same line settles the second.